Most models that support thinking between tool calls get it through the Messages API by default, as part of adaptive thinking. Claude Haiku 4.5 and Claude Opus 4.5 are the exceptions: a request to either one must carry a beta header and use the deprecated extended thinking. Interleaved thinking, as this behavior is called, has just one such header, and its value is `interleaved-thinking-2025-05-14`.